A support agent at a payroll vendor finds two answers about an export feature: one in an official policy document, the other in an account manager's notes. He wonders how much weight each deserves.

Anthropic's customer-support plugin includes the `/customer-research` skill, which ranks sources in five tiers and gives each a confidence rating. The policy document belongs to Tier 1, which covers official internal docs, the knowledge base and policies. Tier 1 is rated High and is trusted unless it is clearly outdated, so the skill says to check dates. The account notes belong to Tier 2, which covers CRM records, support tickets and meeting notes. Tier 2 is rated Medium-High, a step lower, because such material may be subjective or incomplete.

For the agent, the policy document carries more weight, provided its date shows it is not clearly outdated.